**Q: `ANTHROPIC_FOUNDRY_RESOURCE` is set in my shell, yet `ant` ignores Microsoft Foundry. Bug?**

That is intended behavior. A Claude Code setup can export `ANTHROPIC_FOUNDRY_RESOURCE` with no key or token beside it, so the `ant` CLI doesn't take that variable alone as a signal to use Claude in Microsoft Foundry. Three things select Foundry: a Foundry API key, a Foundry access token, or the `--foundry-resource` flag. Adding a key from the Foundry portal to what you already have does it:

```sh
export ANTHROPIC_FOUNDRY_RESOURCE=my-resource
export ANTHROPIC_FOUNDRY_API_KEY=...
```

Setting `ANTHROPIC_FOUNDRY_AUTH_TOKEN` to a Microsoft Entra ID token also selects it. Keep in mind that `ANTHROPIC_API_KEY`, an auth token, a `--profile` profile, Google Cloud settings and AWS settings all take precedence over Foundry, and `ant auth status` shows which is active.